**Q: Structured logs from the Claude apps gateway. Possible?**

Yes. Set the environment variable `CLAUDE_GATEWAY_LOG_FORMAT` to `json` where the gateway process runs. The Claude apps gateway then writes its operational log lines as JSON objects, each carrying severity, time, and message.

```bash
CLAUDE_GATEWAY_LOG_FORMAT=json claude gateway --config gateway.yaml
```

Format and verbosity are separate controls. `CLAUDE_GATEWAY_LOG_FORMAT` decides the shape of each operational line, while `CLAUDE_GATEWAY_LOG_LEVEL` decides how much is logged (`debug`, `info`, `warn` or `error`, with `info` as the default). You can set both on the same process, for instance to get JSON lines at `warn` level.